The founder of a design studio in Leeds needs to end an employee's contract and has never hired a legal professional. She does not know where to look for one.

The termination-review skill in Anthropic's employment-legal plugin includes directions in the message it shows non-lawyers before any go-ahead. Anyone who needs an attorney, solicitor, barrister or other authorised legal professional is told to contact the professional regulator for a referral service:

- In the US, the state bar.
- In England & Wales, the SRA or the Bar Standards Board.
- In Scotland, Northern Ireland, Ireland, Canada or Australia, the Law Society.
- Elsewhere, the jurisdiction's equivalent.

For the founder, that means the SRA or the Bar Standards Board. Once she has found someone, she can bring the brief that the skill has Claude prepare about the termination.